**Q: If I cut a Zoom Probe SDK diagnostic short, I assume the results are simply lost?**

They don't have to be. The Zoom plugin in Anthropic's knowledge-work-plugins repository shows how to end a diagnostic early and keep what it gathered. In its Comprehensive Network Diagnostic Pattern example, the function `stopEarlyAndCollect()` works on the `prober` instance from `@zoom/probesdk` in three steps. First it awaits `prober.stopToDiagnose()`, which gives a partial result. Next it calls `prober.cleanup()`. Finally it returns the partial result to the caller:

```javascript
export async function stopEarlyAndCollect() {
  const partial = await prober.stopToDiagnose();
  prober.cleanup();
  return partial;
}
```

Note the order: the partial result is obtained before `cleanup()` runs.